Fast mode for Claude Opus 4.8 is an option that runs the model at 2.5 times its normal speed. Anthropic announced support for it in a changelog entry dated May 28, 2026, which carried the Beta label. On that date the feature was a research preview, and the Claude API was the only place it was offered. Anthropic described both limits, the preview status and the API-only availability, as applying "for now."